**Archiving a deployment in Claude's beta Deployments API: which endpoint?**

Send a POST to the deployment's `archive` path:

```
POST /v1/deployments/{deployment_id}/archive
```

Replace `{deployment_id}` with the ID of the deployment to be archived. The operation is named Archive Deployment, and it has a dedicated endpoint in the beta Deployments API of the Claude API. It is separate from Update Deployment, which is a POST to `/v1/deployments/{deployment_id}` with no suffix, and separate from Pause Deployment, whose path ends in `/pause`. Archive follows the same pattern as the other deployment actions, namely the POST method, the deployment ID and a final path segment naming the action.